In Anthropic's Claude for Manufacturing plugin, the breakdown-diagnosis skill mines an asset's maintenance history with weight given to recency and to symptom similarity. The search runs on the failed asset first and then on siblings, meaning other assets of the same model, so a new machine with no history is not a dead end. The skill singles out the free-text close-out notes that technicians write, calling them "the highest-value input here and the least used anywhere."